**How to read what a Claude Tag channel stores and what applies to it**

In the Claude Tag API, a beta for Claude Enterprise organizations, a Slack channel inherits settings from broader levels such as its workspace. These steps compare the channel's own values with the effective ones.

1. Send a `GET` request that returns the channel and leave out `include_inherited`. The query parameter defaults to `false`, so `settings` contains only stored values, and anything the channel doesn't store is `null`.
2. Repeat the request with `include_inherited` set to `true`. Now `settings` contains the values after inheritance, and neither `enabled` nor `guest_policy` can be `null`. Every `GET` that returns channels or workspaces accepts the parameter. Java and PHP spell it `includeInherited`, while C# and Go spell it `IncludeInherited`.
3. Look at `sources` (`Sources` in C# and Go), which every channel or workspace object includes. In the first read, a set value points to the channel itself and an unset one has a `null` source. In the second, the source is whichever level sets the value, or `{"type": "default"}` when none does. Instructions are the exception, because their source is a list of levels.
4. If the second read returns `503`, the API couldn't read one of the levels. Send the same request again.

After changing a setting, use a new `GET` to see the effective result. A setup or update response always carries stored values, and adding `include_inherited` to such a request returns `400`. A value that isn't a boolean returns `400` too.